Client View is an option in the Zoom Meeting SDK for the web. The Client View (Basic) example in the Zoom plugin for Claude, kept under `partner-built/zoom-plugin` in the anthropics/knowledge-work-plugins repository, lists when to use it. The first condition is that you want the classic Zoom Web Client look. The second is that you are OK with callback-style APIs and with less UI customization.